**The `session.status_idle` -> `session.status_running` transition and MCP auth retries**

In Claude Managed Agents, the transition from `session.status_idle` to `session.status_running` is the point at which failed MCP (Model Context Protocol) authentication is retried. The case concerned is a vault credential, a stored secret attached to the session, that proved invalid for a declared MCP server. A `session.error` event describes that failure, and the next idle-to-running transition triggers another authentication attempt.